A date suffix appears on only two of the model IDs that can return JSON matching a request's schema on Claude Platform. The Haiku one ends in `20251001` and the Opus one ends in `20251101`. Written out in full, the IDs are `claude-haiku-4-5-20251001` and `claude-opus-4-5-20251101`, and that dated form is how they are listed among the models supported by structured outputs.